An operations analyst at a logistics firm builds a morning report of the matters awaiting her team's review. Her first version shows finished matters mixed in with unfinished ones, and she wonders whether something is broken. Nothing is: the List Review Cases endpoint of the Claude Platform's beta Compliance API returns both open and closed cases unless the `status` parameter is set.

```
GET /v1/compliance/review/cases
```

Setting `status` on the request is what changes that default of returning both kinds. Two other behaviors shape her report. The list covers the review cases of every organization that her API key can reach, so a key with access to several organizations returns cases from all of them. By default, the newest cases come first.